Priya maintains a support bot that answers from her company's help articles. After each change she reads replies one by one and decides by feel whether they improved.

The end-to-end evaluation in the Claude Cookbook guide "Retrieval augmented generation" (published July 2, 2024) replaces that habit. Retrieval augmented generation (RAG) lets Claude draw on a knowledge base when answering. In the evaluation, a judge model compares each Generated Answer from the pipeline with a reference called the Correct Answer. It returns its reasoning and a verdict in XML:

```xml
<content>
<explanation>...</explanation>
<is_correct>true</is_correct>
</content>
```

A failed answer carries `false` inside `<is_correct>`. Priya can count the verdicts for accuracy and read the explanations to see why an answer failed. The recorded run used Claude 3 Haiku for generation and Claude 3.5 Sonnet as the judge, so absolute numbers will differ on current models.